Suppose the Google service account behind a garden-planning assistant on App Engine gets deleted in a cleanup, and months later someone creates a new account with the identical address. The developer wants the Claude API to keep trusting only the original account, while the configuration stays readable to teammates.

With Workload Identity Federation (WIF), the app trades a Google-signed identity token for a short-lived Claude API access token, and a federation rule lists the claims that the token must carry. The safe pattern matches two claims exactly, and a token must satisfy both:

```json
"claims": {
  "sub": "104892101234567890123",
  "email": "inference-worker@my-project.iam.gserviceaccount.com"
}
```

`claims.sub` holds the full numeric unique ID, which Google never reuses, so a recreated account fails the match. `claims.email` holds the readable address. The app needs `format=full` on its metadata server request so that the token includes `email`; a missing `email` claim is the most common Google Cloud-side cause of a failed exchange.